**Q: Can Claude's compliance data feed the security tools we already pay for?**

Yes. The Compliance API, which carries Claude's activity feed events, chat data, and file content, can be integrated with the tools your organization already runs in four categories: CASB (cloud access security broker), DLP (data loss prevention), eDiscovery, and SIEM (security information and event management).

Many vendors in those categories have built integrations on the Compliance API, so look for yours in the article "Get started with Claude Compliance API integrations." The API itself is generally available for Claude chat on Enterprise plans, excluding Public Sector organizations, and for Claude Platform customers.